`instructions` and `enabled` show how differently Claude Tag settings inherit. Claude Tag is Claude working as a Slack teammate, and both fields appear under `settings` in the Claude Tag API (beta, Claude Enterprise only). A channel's `instructions` add to those of its workspace, so the workspace's text still applies. With `enabled`, the channel can go against its workspace: it can turn Claude on while the workspace keeps Claude off.